A warning about a Claude Console organization in Claude Desktop's log or diagnostic report means that the signed-in organization is absent from a list in the device profile. The warning was introduced for third-party (3P) deployments on 2026-11-03 in v4.16336.0, as advance notice that a later release would accept listed organizations only. The remedy is to add the Console organization's ID to the profile's `forceLoginOrgUUID` list.